Suppose an app sorts support tickets into fixed categories and once began the assistant's reply itself to control the format. Claude Sonnet 5.6 rejects that prefilled last assistant turn with a 400 error. For a classification task like this, tools that have enum fields are one replacement. If the prefill only cut introductory text, a system prompt request for a direct answer replaces it. The general substitute for format control, which calls for revised schema keywords and response handling, is structured outputs.